**The very first plan for my EFS storage Terraform wants to destroy two resources. Type yes anyway?**

Don't. When the first plan for the Enterprise Frontier Safeguards (EFS, in beta) customer-owned storage file shows anything to destroy, stop there without confirming.

While you're stopped, check that the file is in a folder of its own, since Terraform loads every `.tf` file it finds. Check also that the folder doesn't belong to a working setup whose roles have fixed names such as `anthropic-efs-ingest`. Applying the seven-role file in such a folder deletes those roles and cuts off Anthropic's access to the Amazon S3 bucket.

Reading the plan isn't a one-time step either. Review it before you type `yes` on each later apply as well.